**Worked example: taking apart a total of 312 mismatches**

Suppose the data-consolidate skill in Anthropic's Claude for Manufacturing plugin joins a production export to an ERP pull and 312 rows find no partner. The skill does not treat that total as a finding, since it gives a plant person nothing to act on. It works through window overlap, then key shape, then genuine one-sided records.

**Step 1: window overlap.** Class 7, the date-window mismatch, is checked before any other class is reported, because a gap in coverage produces apparent mismatches across every key at once and accounts for most large counts. Here the production export covers 1–31 August and the ERP pull covers 1 August to 3 September. If 298 rows trace to those three extra days, the report says so, and the reader knows that a later re-run is an option.

**Step 2: key shape.** Suppose a remaining key reads `451`. Rung 4 of the normalization ladder, the skill's numbered sequence of key adjustments, tests whether a zero-padded variant such as `00451` really exists on the other side. Only then is it Class 3, leading-zero loss, a very common artifact of a spreadsheet opening a CSV rather than a data entry problem. The padding is restored to the source-of-truth width, which is reported. Keys are never padded blindly.

**Step 3: what remains.** A production record cites work order `WO-88213`, which is well-formed, matches at no rung and does not exist in NetSuite. This is Class 1, an orphan record. An unauthorized job may have been run, the order may have been deleted afterward, or the exports may be from different dates. No automatic fix is proposed. With the date window checked, the skill reports the quantities and dates and names the explanation that the surrounding evidence supports.